**MCP over standard input/output only? Or are there network options?**

There are network options. Standard input/output, with both sides on one machine, is the most common setup for the Model Context Protocol (MCP), but it is not the only one. An MCP client (your application's bridge to the tools) and an MCP server (the provider of those tools) can also be connected over HTTP, over WebSockets, or over various other network protocols. As an example, the MCP client inside your server can talk both ways with an MCP server for GitHub over WebSockets. Which one you use depends on your setup.